**Q: We had a connector turned on last quarter, then removed it. People are asking for it again, so I figured I could just re-approve it with our Admin API key. Why am I getting a 400?**

The API cannot bring back a removed connector. If your organization enabled a directory connector earlier and has since removed it, the Approve Connector Request endpoint (`POST /v1/organizations/connector_requests/{directory_connector_id}/approve`) returns HTTP 400 with `connector_previously_removed` in `error.details.error_code`. Only an owner in claude.ai can enable that connector again. When the owner does so, the Connector Request, which gathers the members' requests for that connector, is approved as a result.

The endpoint is part of the beta Connectors API, which requires the `anthropic-beta: ce-connectors-2026-09-16` header. It is available to Claude Enterprise organizations only, excluding those with HIPAA readiness enabled.